One hour and 90 days are the two lifetimes that govern Zoom OAuth token renewal. Every access token lasts 1 hour, whichever flow issued it. The 90-day figure is the expiry of the refresh_token used by the User flow (`authorization_code`) and the Device flow (`urn:ietf:params:oauth:grant-type:device_code`). The Server-to-Server Account flow (`account_credentials`) and the chatbot Client flow (`client_credentials`) renew by asking for a fresh token instead. Both figures come from the quick reference table in the Zoom plugin's zoom-oauth skill (anthropics/knowledge-work-plugins).